A product manager's PRD has been quizzed by a fresh reader, and the answers came back mostly right. He still suspects the document takes something untrue for granted, or says one thing about the launch scope early on and another thing later.

In Anthropic's doc-coauthoring skill (anthropics/skills on GitHub), question answering is only part of Reader Testing, the stage that tries a document on a context-free Claude instance called Reader Claude. Where sub-agents are available, for example in Claude Code, the skill adds another step: Claude announces additional checks and invokes a sub-agent to check the document for ambiguity, false assumptions and contradictions, then summarizes any issues found. If there are issues, Claude reports that Reader Claude struggled, lists the specific issues, says it intends to fix the gaps, and loops back to refinement for the problematic sections.